**I'm building a dashboard on Claude Code's OpenTelemetry metrics. How do I pull out what auto mode's classifier costs us?**

In the cost and token metrics, filter the `query_source` attribute for `"auxiliary"`, then group by the `model` attribute and read the group for the classifier's model, Claude Sonnet 5 by default. The number isn't a pure classifier figure, because it also includes any other `"auxiliary"` usage of that model. Claude Code's own auto mode classifier requests are part of the OpenTelemetry totals on v2.1.326 and later, when you use credentials such as an API key, cloud account, or Enterprise `/login` sign-in.